**The two components of Skillfully's platform**

Skillfully's job simulation platform, which the recruiting company powers with Claude, rests on two core components. The first is a backend for designing and deploying customizable simulations, the interactive scenarios in which candidates demonstrate their capabilities. The second is an assessment engine that evaluates how candidates behave in those scenarios and generates objective proficiency scores. Anthropic's case study of Skillfully describes this structure.